`anthropic-java-client-okhttp` is the Anthropic Java SDK artifact that depends on OkHttp, and it exposes two classes: `AnthropicOkHttpClient` and `AnthropicOkHttpClientAsync`. A project can get them through `anthropic-java`, an artifact with no logic of its own. `anthropic-java` depends on both `anthropic-java-client-okhttp` and `anthropic-java-core` and exposes the APIs of each.